**If I map a retired plugin to `null` in my Claude Code marketplace's `renames`, what happens on users' side?**

Take a `marketplace.json` with this top-level map:

```json
"renames": {
  "legacy-linter": null
}
```

For a user who still has `legacy-linter` enabled, Claude Code drops that old key from the user, project, and local settings scopes. The person also sees a notice naming your marketplace, for example `Removed from the "your-marketplace" marketplace`. A `null` value is how you record that a plugin is gone when you take its entry out of `plugins`, and it spares users the `Plugin "<name>" not found in marketplace` error.